`CreateEnvironment`, `ListEnvironments`, `UpdateEnvironment`, `ArchiveEnvironment` and `DeleteEnvironment` are AWS IAM actions that Claude Platform on AWS defines under the `aws-external-anthropic` service prefix. Each one authorizes a single API route:

| Action | Route |
| --- | --- |
| `CreateEnvironment` | `POST /v1/environments` |
| `ListEnvironments` | `GET /v1/environments` |
| `UpdateEnvironment` | `POST /v1/environments/{id}` |
| `ArchiveEnvironment` | `POST /v1/environments/{id}/archive` |
| `DeleteEnvironment` | `DELETE /v1/environments/{id}` |

A policy statement refers to them with the prefix attached, for example `aws-external-anthropic:UpdateEnvironment`.